**Q: I'm reviewing validate-plugins for shell injection. Are the invariant checks its only defense against hostile values in a PR?**

No, there is a second layer. Besides its invariant checks (the numbered policy rules on marketplace entries), the `validate-plugins` action in anthropics/claude-plugins-community re-validates every contributor-controlled value, namely `url`, `repo`, `sha` and `path`, with `assert_safe_*` helpers immediately before shell use. Every interpolation is double-quoted, and all git invocations use `--` end-of-options markers. One measure falls to the consuming workflow, which should set `permissions: contents: read`:

```yaml
jobs:
  validate:
    runs-on: ubuntu-latest
    permissions:
      contents: read
```